Every morning Lena, a freelance technical writer, retypes the path to her style-checking plugin when she launches Claude Code. When she forgets, her skills aren't there.

A skills-directory plugin removes that step. Claude Code's personal skills directory is `~/.claude/skills/`, and any folder there that contains a `.claude-plugin/plugin.json` counts as a skills-directory plugin. That JSON file is the manifest, which names the plugin. Lena moves her plugin so that its manifest sits here:

```text
~/.claude/skills/style-check/.claude-plugin/plugin.json
```

Claude Code loads every such folder when a session starts. She passes no flag and runs no install command. The one exception concerns managed machines: if an administrator has blocked skills-directory plugins, the folder doesn't load.